How does a client let the Claude API carry on with server-side tool work, such as web search or code execution, that hit the server loop's iteration limit? It hands the partial response back exactly as received. The content goes into the conversation as a new assistant message, without edits, and the next request makes the server resume from that point. The Python line that records the response is:

```python
messages.append({"role": "assistant", "content": response.content})
```

A fresh API request with the updated `messages` follows. This is the handling for any response whose `stop_reason` is `"pause_turn"`.